**Q: My memo scaffold has a bracket saying RESEARCH NEEDED where the rule should be. What is that for?**

The `memo` skill in the legal-clinic plugin of Anthropic's anthropics/claude-for-legal repository treats the Rule part of IRAC (Issue, Rule, Application, Conclusion) as a research gap, not a conclusion. The block states what you must find and where to start. The skill's eviction example reads:

```
[RESEARCH NEEDED: [State] habitability doctrine — warranty of habitability
elements, what conditions qualify, remedies available including rent offset.
Start with: [State] landlord-tenant statute, then case law on heater/heat
specifically. See /research-start for a roadmap.]
```

In that example you begin with the state's landlord-tenant statute, move to case law on heater/heat specifically, and can turn to `/research-start` for a roadmap.